The Usage and Cost Analytics API tracks an organization's usage and costs on Claude Platform. It is in beta, and its endpoints are `/v1/organizations/analytics/usage` and `/v1/organizations/analytics/cost`. It should not be confused with the similarly named Usage and Cost API, which is the legacy API for this data and whose usage endpoint is `/v1/organizations/usage_report/messages`.